**`response.input_transformations` in the Anthropic Python SDK**

`response.input_transformations` on a beta Messages response holds the reports of dropped thinking. Each entry has a `type`, a `path` to the block and a `reason`. This Python code requests it from `claude-opus-5-6`, a model with preserved thinking, then counts the thinking blocks in the reply and prints every drop. `messages` is your conversation so far.

```python
client = anthropic.Anthropic()

response = client.beta.messages.create(
    model="claude-opus-5-6",
    max_tokens=16000,
    thinking={
        "type": "adaptive",
        "block_binding": {"prefix_mismatch_behavior": "drop_block"},
    },
    messages=messages,
    betas=["thinking-binding-controls-2026-08-01"],
)
thinking_blocks = sum(block.type == "thinking" for block in response.content)
entries = response.input_transformations or []
for entry in entries:
    if entry.type == "thinking_dropped":
        print(entry.type, entry.path, entry.reason)
```